An integration that needs to react to the deletion of a Zoom meeting has a dedicated Zoom WebSocket event for it. According to the sample in the Zoom plugin's WebSockets event reference, the event's `payload.object` lists just three fields, which are `id`, `uuid` and `host_id`. That event carries the name `meeting.deleted` in its `event` field, and its sample object looks like this:

```json
"object": {
  "id": 1234567890,
  "uuid": "abcdefgh-1234-5678-abcd-1234567890ab",
  "host_id": "xyz789"
}
```